A computer science student is adding live video to a Flutter capstone project. He has the pieces working separately but is unsure whether to set up his callbacks before or after entering the call.

The Zoom plugin's Video SDK Flutter preflight runbook, in the anthropics/knowledge-work-plugins repository on GitHub, gives this lifecycle order:

1. Initialize the SDK client/context and register event listeners.
2. Generate or fetch the session token from the backend.
3. Join the session and establish media streams.
4. Handle participant, media and control events during the active session.

Event listeners, the code that receives callbacks from the SDK, are registered in the first step, ahead of the token and the join. Order has practical consequences: the same runbook names a listener binding or order issue as one possible cause of stuck media state. The student should move his listener registration up to initialization.